A home-inventory app lets people photograph a shelf, and its developer wants Claude to answer a question about each photo. So far every request sends a plain string, which leaves no place for a picture.

Vision in the Claude Messages API handles this. The user message's `content` becomes a list of content blocks, which are typed pieces of a message. One block has the type `image` and holds a `source`; another has the type `text` and holds the question. Anthropic's Python SDK examples put the image block first and the text block after it.

```python
import anthropic

client = anthropic.Anthropic()
response = client.messages.create(
    model="claude-opus-5-6",
    max_tokens=16000,
    messages=[{
        "role": "user",
        "content": [
            {"type": "image",
             "source": {"type": "url", "url": "https://example.com/image.png"}},
            {"type": "text", "text": "What's in this image?"}
        ]
    }]
)
```